A backend engineer maintains a system that searches a large codebase for relevant snippets and passes them to a model. The answers are often wrong, and he wonders whether giving the model everything at once would work better.

Headstart, an AI-native software development company, made that switch. It had used RAG (retrieval-augmented generation), which fetches selected pieces of content for the model. A context window is the amount of text a model can take in at once. In Anthropic's case study, co-founder Nicole Hedley said that when Claude's 200K context window was released, Headstart "ripped out the entire RAG and just put it in the context window instead and it went from 60 percent accuracy to 98. It was quicker, cheaper, better, everything." Those figures are Hedley's report of Headstart's own result in handling large codebases.